**Q: My nightly job saves the pagination cursor from the Claude Enterprise user cost report and picks up from it later. Last night it died with HTTP 410. Can I just retry with the same cursor?**

Retrying won't help, because that cursor has expired. On the legacy `GET /v1/organizations/analytics/user_cost_report` endpoint, the `next_page` cursor (the opaque value you pass as `page`) can expire once the underlying data refreshes, and that data is typically refreshed every 4 hours. A request carrying an expired cursor returns HTTP 410. Pagination then has to begin again from the first page, so make the job handle a 410 by dropping the `page` parameter and starting over.